A timeout or a 5xx error while creating a Claude Tag Bundle (a named set of access for Claude in a Slack channel or workspace) calls for a check before any retry. The caller should pause briefly, list the Bundles, and only then consider sending the request again. The reason is that `display_name` values need not be unique, so repeating the call creates another Bundle. This applies to the beta Create Bundle endpoint, `POST /v1/organizations/claude_tag/bundles`.